`scroll` is a member tool of Claude's computer use toolset (`computer_toolset_20260801`). A call arrives as a `tool_use` block with `"name": "scroll"` and `"toolset_name": "computer"`, and your application performs it. The block below scrolls down three clicks of the wheel at position `[500, 400]`, given in screenshot pixels:

```json
{
  "type": "tool_use",
  "id": "toolu_01Yc5h8UmZ2xNv4qA7bP9fRd",
  "name": "scroll",
  "toolset_name": "computer",
  "input": {
    "coordinate": [500, 400],
    "scroll_direction": "down",
    "scroll_amount": 3
  }
}
```